A marketing agency runs a competitor research agent and charges each client for model costs. One response involves two models with different prices, and the billing script needs to know which tokens belong to which.

The agent uses the advisor tool (beta) on the Messages API. An executor model does the task, and each advisor call runs as a separate sub-inference. Both are reported in the `usage.iterations[]` array, where `type` tells the script which rates apply. Entries with `type: "message"` are billed at the executor model's rates. Entries with `type: "advisor_message"` are billed at the advisor model's rates and carry a `model` field naming the advisor:

```json
{
  "type": "advisor_message",
  "model": "claude-opus-5-6",
  "input_tokens": 823,
  "cache_read_input_tokens": 0,
  "cache_creation_input_tokens": 0,
  "output_tokens": 1612
}
```

The script prices this entry at the rates for `claude-opus-5-6` and the `message` entries at the executor's rates.